Building a highlight reel, a montage or a compilation starts with finding the right segments, cutting them and joining them. With Claude, the search can run on spoken words or on what appears in the picture, over a single video or a searchable library. The marketplace connector whose listing describes this whole sequence is VideoDB.